Suppose a new client at a law school clinic names an opposing party that the clinic may have represented before. That possible conflict of interest goes to the supervising professor as a flag, and Claude does not settle it. This is how the client-intake skill of the legal-clinic plugin in Anthropic's claude-for-legal repository is written: resolving conflicts appears on its list of things it does not do, and its instruction is to surface the conflict, not resolve it.